Lena, a freelance mobile developer, had grown used to Claude checking and reviewing its work in Claude Code without being asked. After an update the checks stopped appearing, and she began to suspect a broken configuration.

Nothing was misconfigured. Claude Code 2.1.215, released on July 19, 2026, stopped Claude from running the `/verify` and `/code-review` skills on its own. Both skills remained available, and the user became the one who starts them. When Lena wants verification she types:

```
/verify
```

When she wants a review of her code she types:

```
/code-review
```

On 2.1.215 and later, a workflow that depends on either skill needs an explicit step in which she invokes it, for example just before she opens a pull request.